The running thing that carries out one particular task and produces outputs in Claude Managed Agents is called a session. It lives inside an environment, which determines the sandbox it runs in. What the session is an instance of has its own name: the bundle of model, system prompt, tools, MCP servers and skills is the agent. Both terms are core concepts of Managed Agents, which is in beta.